A software team lead has watched several AI trials work well in demos and then stall. She wants a conference session that she and her department head can both learn from, since he thinks about management and she thinks about daily development work.

The Mizuho Financial Group session at Code with Claude addresses both of them. According to its description, it offers real examples of moving beyond PoCs, meaning proofs of concept, and presents them from management and development-floor perspectives alike. The examples use four things: Claude Code, Skills, MCP and a custom harness.

Tatsuto Fujii and Kentaro Someya give the session. The examples accompany their walk-through of the AI Oriented Architecture (AIOA) and the agent platform that they built to meet financial-grade governance and auditability.